# Troubleshooting: a skill's files are missing or won't open (Claude Desktop, Claude for Government)

A skill holds its instructions in `SKILL.md` and may include other files, such as scripts and resources. The entries below cover cases where those other files are gone or unreadable.

**An uploaded skill has its instructions but nothing else**

Check when you uploaded it. A skill uploaded before Claude Desktop 2.19675.1 kept `SKILL.md` and lost every other file. To recover them, update the app, upload the original file again, and select **Upload and replace**. That choice overwrites any changes you made to the skill after the first upload.

**A file vanished after you uploaded a new package**

A `.skill` or `.zip` file that contains several files replaces the entire skill, and any file that the package leaves out is deleted. New instructions behave differently: uploading a new `SKILL.md`, or saving the one that Claude rewrites in Chat, leaves the skill's other files untouched.

**Claude says in Chat that it can't open a Word, Excel, or PowerPoint file in the skill**

In Chat, these formats need the **Advanced file analysis in Chat** feature. Part of that feature downloads in the background, so wait a few minutes and try again. If Claude still can't open the file, ask your administrator. Text files (`.md` or `.txt`) don't depend on this feature.